Bearer tokens (Amazon Bedrock API keys) for Claude in Amazon Bedrock carry the permissions of an IAM identity, and the token type decides which identity. For a short-term token it is the IAM identity that generated the token. For a long-term token it is the IAM user that the token belongs to. Whichever identity applies must hold both of these permissions to call the `bedrock-mantle` endpoint:

```
bedrock-mantle:CallWithBearerToken
bedrock-mantle:CreateInference
```